Anyone looking for Claude's Max 20x plan after October 30, 2026 should look for the name Ultra instead. Anthropic announced the renaming that day in the Claude changelog, where it posts product changes. The two names refer to one plan at different times: Max 20x is the former name and Ultra is the name that replaced it.